**Can a team on AWS or Google Cloud pair an executor with an advisor?**

Yes, in beta. A setup in which a faster Claude model (the executor) asks a more intelligent one (the advisor) for guidance works on Claude Platform on AWS and on Claude Models on Google Cloud (Anthropic managed), just as it is available on the Claude API. Because the feature is still in beta, each request has to opt in through a header. The feature is the advisor tool, and the required header value is `advisor-tool-2026-03-01`.